The last run of values is what to keep when a prompt asks Claude Sonnet 5.5 for several JSON values in sequence, for instance one record on each line. A run means consecutive values with only spaces, commas or line breaks between them. After extraction, verify that the expected fields are present, and retry a single time if they aren't. In testing, parsing prompt-requested JSON from the end of the reply this way made nearly every response usable and did not alter accuracy.